The example text for Section 10.1.3 of the FDA protocol template in Anthropic's clinical-trial-protocol skill requires customization. It extends confidentiality to testing of biological samples and genetic tests as well as clinical information, and releases no information about the study or its data to any unauthorized third party without the sponsor's prior written approval. The study monitor, other authorized sponsor representatives, and representatives of the Institutional Review Board (IRB), regulatory agencies or the pharmaceutical company supplying study product may inspect all records the investigator must maintain, including medical and pharmacy records.